**Which ID goes in the Claude Tag workspace resource?**

*Q: All I have is Slack's workspace ID, the one starting with T. Is that the `id` for the Claude Tag workspace resource in Terraform?*

No, the resource takes the workspace's `slws_` ID, Claude Tag's identifier for it. Anthropic's Terraform provider has a data source that finds it from Slack's ID:

```hcl
data "anthropic_beta_claude_tag_slack_workspace" "main" {
  find_one_by = {
    slack_workspace_id = "T01ABCD2EFG"
  }
}

resource "anthropic_beta_claude_tag_slack_workspace" "main" {
  id = data.anthropic_beta_claude_tag_slack_workspace.main.id

  settings = {
    enabled = true
  }
}
```

Slack's ID goes in `find_one_by`, and the resource references the data source's `id`. The workspace must already be set up in Claude Tag, whose API is a Claude Enterprise beta. The first apply clears stored settings that `settings` omits.